Building an industry landscape report can be ordered as a six-part sequence: first fix the scope, next survey the market, then map the competitive landscape, set the valuation context, draw out the investment implications and finally produce the output. That sequence is the workflow Anthropic wrote into sector-overview, a skill of the market-researcher agent plugin in the anthropics/financial-services GitHub repository.